**`cost_type` values, and how `token_type` differs**

`cost_type` names the kind of charge on the cost endpoint (`GET /v1/organizations/analytics/cost`) of Claude Platform's beta Usage and Cost Analytics API: `tokens`, `web_search`, `code_execution`, or `session_usage`. Adding `group_by[]=cost_type` expands each row into one row for every cost type. `token_type` has a narrower reach. With `group_by[]=token_type`, only the token cost is split, producing one row for every token type, for example `cache_read_input_tokens`.